A language-learning product already lets people sign in with Claude and holds a refresh token for each of them. Its developer now adds sign-up from the product's connector and plans to copy the same list of scopes into the new flow.

One scope should be dropped. In signing in with Claude (beta), the sign-in request that the connector's authorization server sends to `auth.claude.com` should leave `offline_access` out of `scope`. A new sign-in that includes it can end the refresh token that the product has for that person.

The place to obtain a refresh token is the product's own sign-in. The language app requests `offline_access` when the person signs in from the product itself, and omits it when the person arrives by adding the connector in Claude.